The Android design guidance in the Zoom plugin's Video SDK skill closes with a rule on session actions: "Treat join/start-media/leave as explicit state transitions." It names three actions, which are join, start-media and leave, and asks that a Zoom Video SDK app on Android handle each as an explicit change of state. The Zoom plugin is partner-built and sits in Anthropic's knowledge-work-plugins repository on GitHub.